**Q: My teammate on a Mac gets charts from Claude Code's chart tool in Code sessions. I'm on WSL and don't. Why, and can admins disable it?**

Platform support explains the difference. In Claude Desktop on third-party (3P) 19.28495.1 or later, Claude can draw charts with Claude Code's own chart tool when the Code session runs on a macOS or Linux device, or over SSH on a macOS or Linux host. A session on Windows or in WSL has no such charts.

Administrators can turn these charts off by adding `mcp__easel__chart` to `disabledBuiltinTools`. The tool is also off for an organization managed from the Enterprise Admin Console that has zero data retention.